**To estimate runtime cost, I multiply wall-clock time by the number of threads. My estimate comes out far above what the session reports. What am I getting wrong?**

The multiplication by thread count. In Claude Managed Agents (beta), running time is priced on the session's `usage.active_seconds`, at a list rate of $0.08 per hour. At the session level, a period in which several concurrent threads are active counts once, not once per thread.

If four threads are active over the same 15 minutes, the session accrues 15 minutes of active time, which is $0.02 at list rates. Your formula would count an hour. Read `usage.active_seconds` from the session object instead of deriving it. Java and PHP call the field `usage.activeSeconds`, and C# and Go call it `Usage.ActiveSeconds`.